Viktor's script turns templates into hundreds of logic puzzles for testing models. He found a few broken puzzles, deleted them, and then found more with the same flaw. Now he is considering a rule that screens out bad ones afterward.

The audit checklist of the eval-audit-and-sweep skill, from Anthropic's "Picking the Right Model" workshop, advises otherwise: "fix the generator, not the filter." It applies to eval tasks produced by a pipeline, whether templated, synthetically generated or model-written. Problems found in the output are usually symptoms of something upstream. Patching individual bad items or adding a post-hoc filter, one applied after generation, tends to leave siblings of the same bug in place. The checklist has Claude suggest adjusting the generator and regenerating the tasks, which for Viktor means correcting his script and producing the set again.